**Q: Where in Claude Console is the page for restricting which tools Claude Code can use?**

Claude Console/API doesn't have one. It offers no native UI for enforcing Claude Code policies. On Console, you can still distribute settings, but you have to push them to developer machines yourself, either with mobile device management (MDM) software such as Jamf or Intune, or with configuration management tools such as Ansible or Puppet.

Claude Enterprise is where the native UI exists. Admins use it to set allow and deny rules in managed-settings.json, the managed settings for Claude Code, and those rules determine which tools Claude Code is permitted to use.